**Defining the tools that semantic search looks through**

Before semantic tool search can run for Claude, there must be tool definitions to search. Each one is a Python dictionary giving a `name`, a `description` and an `input_schema` of `"type": "object"` with `properties` and a `required` list:

```python
{
    "name": "get_air_quality",
    "description": "Get current air quality index and pollutant levels for a location",
    "input_schema": {
        "type": "object",
        "properties": {
            "location": {
                "type": "string",
                "description": "City name or coordinates",
            }
        },
        "required": ["location"],
    },
}
```

This tool joins `get_weather`, `get_forecast` and `get_timezone` in the weather category. The Claude Cookbook recipe "Tool search with embeddings" collects such dictionaries in a list named `TOOL_LIBRARY`.